**Context accumulation in long-horizon agents**

Context accumulation is a common challenge for developers who build long-horizon agents with Anthropic's API. Three kinds of content build up in the context window as the agent works: tool results, the model's own reasoning, and user messages. The buildup eventually ends in one of two ways. Either the agent hits the token limit, or the developer starts paying for context that is no longer helping the agent do its job.